**Q: What has to be in place for quote-build to time operations in Fusion?**

A: The quote-build skill in Claude for Manufacturing calls this the CAM path, and it runs when three conditions hold: Fusion is connected with its Manufacturing workspace, a confirmed geometry estimate has a `document_ref`, and cutting data exists either in the Plant context (the plant's settings block) or as a named Fusion tool library. Without Fusion Manufacturing, only the feature path runs, which calculates cut time per feature from cutting data, and the internal sheet says so. The Fusion connector calls, along with the behaviors that break them, are documented in `design-space-explore/reference/cad-adapter.md`. The skill says to read that file before making the first call.